Your client answers every custom tool call, yet the agent also has a built-in or MCP tool set to ask for confirmation. In Claude Managed Agents (beta), those requests come through different events than `agent.custom_tool_use` and need a branch of their own. Blanket approval there is a trap, since it makes the `always_ask` policy act the same as `always_allow`. The branch should match calls whose `evaluated_permission` is `ask` on `agent.tool_use` or `agent.mcp_tool_use`.